**What does the Patsnap IP Plugin for Claude actually do?**

The Patsnap IP Plugin brings patent search, analytics and intellectual property (IP) intelligence into an AI assistant. Patsnap makes it, and it is listed in the Claude plugin marketplace. The listing names three kinds of work as examples: prior art searches, freedom-to-operate (FTO) research and patent landscapes, followed by "and more." Patsnap's listing also makes a claim about sourcing, in these words: "Every finding traceable to its source." That statement is the listing's own description of how the plugin presents its results.